**Claude Sonnet and Claude Haiku on the Google Cloud advisor list**

Claude Sonnet has four entries and Claude Haiku has two on the advisor tool's model list for Claude Models on Google Cloud (Anthropic managed), which covers the Messages API in beta. The Sonnet entries are Claude Sonnet 5.6, Claude Sonnet 5.5, Claude Sonnet 5 and Claude Sonnet 4.6. The Haiku entries are Claude Haiku 5.5 and Claude Haiku 4.5. The advisor tool itself lets an executor model consult a higher-intelligence advisor model for strategic guidance while generating.